An organization that deploys several managed sources for Claude Code can have all of them composed, rather than only the highest-priority one used, through `managedSourcesBehavior`. A second question arises when an SDK or IDE host passes restrictions while managed settings are deployed: the choice to apply or drop them is made with `parentSettingsBehavior`. Neither key works in user, project, or local settings files; managed settings are the only place for them.